# How to Set Up the Zoom Video SDK on the Web Around Its Known Limits

These steps follow the "Known Limitations & Quirks" reference that ships with the general skill of the Zoom plugin, a partner-built Claude plugin in Anthropic's knowledge-work-plugins repository.

**1. Use the Web npm package.** Zoom's Meeting SDK and Video SDK normally require a signed-in download from the Zoom Marketplace at marketplace.zoom.us, but the Web npm packages are exempt. A native version of the same product would need the Marketplace download, because public package managers do not offer the SDKs for native platforms.

**2. Decide on the SharedArrayBuffer headers.** Basic functionality has not required them since v1.11.2, when they became elective for it. Some features still need them, and in that case send both:

```
Cross-Origin-Opener-Policy: same-origin
Cross-Origin-Embedder-Policy: require-corp
```

**3. Generate the SDK signature.** Zoom may reject a token unless its expiry time `exp` and issue time `iat` satisfy `exp - iat >= 2 hours`. To keep the token short-lived anyway, backdate `iat` by two hours and set `exp` ten seconds ahead:

```javascript
const iat = Math.floor(Date.now() / 1000) - 7200; // 2 hours ago
const exp = Math.floor(Date.now() / 1000) + 10;   // 10 seconds from now
```

**4. Render all video through one control.** Create a single rendering control and use it for every participant's video. Do not create a separate control per participant, since the reference reports that multiple rendering controls severely degrade performance. A call with six participants, for example, still uses one rendering control.